**We picked the Admin curated posture in Claude, so connector access is restricted too, right?**

Not by that choice. A governance posture such as "Admin curated" covers skills and plugins, and it does not currently control connector access. Connectors, which give Claude access to tools such as Google Drive, Slack, Salesforce and GitHub, are managed separately. They are turned on or off for the whole organization. On Enterprise plans, they can also be scoped per group through custom roles. So turning User-created skills, Skill sharing and Publishing to Off does not decide who can reach a given connector. Review connector access as its own decision, using the org-wide switch and, on Enterprise, custom roles.